# Case study: assigning Claude models to three queues in a developer tool

A small company runs three kinds of jobs and gave each its own model.

**Queue 1: bug fixes and short generated functions.** The team picked Claude Sonnet 5.6, which is built for well-scoped coding, agent, and enterprise workloads. Bug fixes and targeted code generation are among its typical uses, alongside data analysis, content creation, visual understanding, and agentic tool use. Its comparative latency is Fast, and it costs $2 / $10 per million input / output tokens.

**Queue 2: tagging incoming tickets.** Response time and price mattered most here. Claude Haiku 5.5 is rated Fastest and is priced from $0.10 / $0.50.

**Queue 3: overnight reviews.** Nobody waits on these, so a Moderate rating was acceptable, and both Claude Opus 5.6 ($4 / $20) and Claude Fable 5.2 ($8 / $40) carry it. The team chose Claude Opus 5.6 for its lower price and later reliable knowledge cutoff: October 2026, the same as Claude Sonnet 5.6, against June 2026 for Claude Fable 5.2 and Claude Haiku 5.5.

Two details went into the team's notes. First, defaults differ on the Claude API: effort is `high` on Claude Fable 5.2 and `medium` on the other three. Adaptive thinking, where the model decides how much to think, is always on for Fable 5.2, Opus 5.6, and Sonnet 5.6, while Haiku 5.5 is listed simply as Adaptive. Second, latency ratings are relative to the current lineup, and real timings vary with prompt length, output length, and thinking effort.

Capacity played no part, as each of the four offers 1M tokens of context and 128K of output.